**Claude Code hook script on `Edit|Write`: how do I know which file was changed?**

Read the `.tool_input.file_path` field with jq and keep the result in a variable. In a bash hook script registered under the `Edit|Write` matcher, one line does it:

```bash
file=$(jq -er '.tool_input.file_path')
```

From then on `$file` holds the path of the edited file. Claude Academy's example `PostToolUse` hook uses that value to decide whether the file is an API endpoint and to pass the file to a check script. The approach depends on jq being installed, so the example also handles jq being missing or failing: it tells Claude that the edit was not checked and exits with code 2.